**"On Bedrock, betas go in the body." Always?**

*That's what our wiki says. We're adding `bedrock-mantle` endpoints and Microsoft Foundry.*

Your wiki describes only Amazon Bedrock's InvokeModel API, which reads an array in the request body, one beta name per element:

```json
{"anthropic_beta": ["thinking-binding-controls-2026-08-01"]}
```

Claude in Amazon Bedrock (`bedrock-mantle` endpoints) uses a header, as do Microsoft Foundry, Google Cloud, Claude Platform on AWS and the Claude API:

```
anthropic-beta: thinking-binding-controls-2026-08-01
```

The name is spelled identically on each platform that accepts it. Acceptance varies, though: a given beta isn't necessarily available on every platform, so confirm support for the ones you depend on.